# Briefing: Zoom's Division and Commerce Scopes

**Where this comes from.** Anthropic's knowledge-work-plugins GitHub repository contains the Zoom plugin under `partner-built/zoom-plugin`. Its file `skills/oauth/references/classic-scopes.md`, drawn from Zoom's developer docs, maps Zoom's classic OAuth scopes (named permissions) to their associated APIs. Categories include Zoom User, Zoom Video Management, ZoomCommerce and ZoomVirtualAgent. In two of them, Zoom User and ZoomCommerce, every listed scope ends in `:admin`.

**Divisions (Zoom User).** Viewing is handled by `division:read:admin`, which covers List divisions, Get a division and List division members. Managing is handled by a scope that the reference spells `division:wirte:admin`, so a search of the file for "division:write" will not match it. It covers the APIs to create, update, get, assign and delete a division. Get a division is the one API that appears under both.

**Commerce reads.** With `zoom_commerce:read:admin`, an account admin has read access to the Zoom Commerce API:

- Sales records: a Zoom partner's quotes, orders, deal registrations and campaigns
- Subscriptions: paid, trial and subscription changes
- Accounts associated with the partner
- Billing: invoices and billing documents, PDFs included, for a distributor or reseller
- Files attached to a quote or deal registration
- The product catalog and a downloadable pricebook

**Commerce writes.** With `zoom_commerce:write:admin`, an account admin has write access:

- Create an end customer account and add contacts
- Create and update deal registrations
- Create and update subscription quotes, and submit them for provisioning
- Create subscription orders
- Preview delta metrics and subscriptions in an order or a quote
- Upload a PDF attachment for a deal registration or quote